A single 3xx response from an OpenTelemetry collector immediately stops the Claude API from delivering to it. No failure threshold has to pass first, and the API does not go on to the redirect target, because redirects are never followed. The telemetry destination, a resource of the beta organization endpoints, moves to state `disabled`, and its read-only `reason` has the type `redirect`.